The phrase "Link your Claude organization" identifies the Linked billing button in Claude Platform OAuth (beta, subject to change). It does not appear among the six phrases listed for the Claude sign-in button. Two similar wordings go the other way: "Link your Claude account" and "Link your Claude identity" are on the sign-in list, and neither is given for Linked billing.